**Can't change the data retention setting on our Claude Platform workspace anymore. Last week we attached our own encryption key. Related?**

Yes. On Claude Platform, attaching a customer-managed encryption key (CMEK) to a workspace locks that workspace's data retention setting. You can't get around the lock by detaching the key, because attaching can't be undone: the key can't be removed or replaced, and the workspace can't go back to having no key. For any other workspace where you intend to use CMEK, settle the retention setting first and attach the key second. Claude Platform does let you create a new workspace, with a different key or with none, and move your traffic to it.